The administrator of a mixed-practice firm, where some lawyers handle employment matters and others do estate planning, wants to know whether there is anything to search before he has gathered any links of his own. The registry-browser skill of the Legal Builder Hub plugin, in Anthropic's claude-for-legal repository, lists one default registry, or collection of community skills: lpm-skills.

The lpm-skills registry holds 14 legal project management skills. They are practice-agnostic, meaning they are not tied to one area of law, which suits a firm like his. The registry-browser skill describes lpm-skills as a "Good starting point." Its list of defaults also leaves space for other registries to be added as the ecosystem grows.